In an ordinary chat about vacation plans, a high school coach asks Claude whether he can afford a cabin rental. Claude answers using his checking balance without first asking permission, and he wonders whether something is misconfigured.

This is the default for accounts linked through Personal Finance, which is in beta on Pro, Max, and Ultra plans in the US. In chats, Claude reads linked accounts without asking each time. He can change that with the setting for Plaid, the network that connects Claude to his bank, found under "Connectors" after selecting "+" at the message box.

Changing the connections themselves works differently from reading them. Claude asks before it links or unlinks a bank in a chat, so if the coach tells it to add his credit union, he gets asked first.